**How wide an audit for broken Claude reasoning has to be**

Any code that can alter `system`, `tools` or `messages` between one request and the next in a conversation belongs in the audit. Those three request parts are the ones the Claude API recomputes and matches against the record in each returned `thinking` block's `signature`. That comparison is the preserved-thinking check. It runs only on models that have preserved thinking, such as Claude Fable 5.1, Claude Opus 5.5 and Claude Sonnet 5.5, so confirm which model the code calls.